On a bicycle shop's website, a front-end engineer is adding a status banner to the shared-browsing feature. It should change when a helper arrives, leaves or something fails, so he needs the exact names of the signals to listen for.

The `zoom-cobrowse-sdk` skill in the partner-built Zoom plugin (anthropics/knowledge-work-plugins) lists nine Zoom Cobrowse SDK session events:

```
pincode_updated
session_started
session_ended
agent_joined
agent_left
session_error
session_reconnecting
remote_assist_started
remote_assist_stopped
```

For his banner the relevant names are `agent_joined`, `agent_left` and `session_error`. The two remote assist events relate to the feature that lets an agent scroll the customer's page. The skill documents every event type in `references/session-events.md` and shows how to handle lifecycle events in `examples/session-events.md`. It also points to `session_error` for debugging session connection issues.